**A `claude --bare -p` loop over files (bash)**

This bash loop runs Claude Code once per file listed in `files.txt`:

```bash
for file in $(cat files.txt); do
  claude --bare -p "Migrate $file to the new logger API and commit. Reply OK or FAIL." \
    --allowedTools "Read,Edit,Bash(git add *),Bash(git commit *)" \
    --permission-mode dontAsk \
    --max-turns 20
done
```

Claude replies `OK` or `FAIL` when a run finishes. A run that reaches the 20-turn limit exits with an error instead. Try it on three files first, see what goes wrong, fix the prompt, and then run the rest. `--bare` doesn't use your claude.ai login, so provide `ANTHROPIC_API_KEY`, an `apiKeyHelper` in a `--settings` file, or cloud provider credentials.